On his first day with the team's new tooling, a paralegal named Tomasz wants a summary of legal matters but cannot remember what to type. His team uses the legal plugin from Anthropic's anthropics/knowledge-work-plugins repository, whose `/brief` skill takes a mode as its argument:

```
/brief daily              # Morning brief of legal-relevant items
/brief topic [query]      # Research brief on a specific legal question
/brief incident [topic]   # Rapid brief on a developing situation
```

The skill's argument hint gives the same choices in short form: `[daily | topic <query> | incident]`. Forgetting the mode is not a dead end. When no mode is specified, the skill tells Claude to ask the user which type of brief they need, so Tomasz can type `/brief` alone and choose once he is asked.